**Offering data through the MCP connector**

The MCP connector, a beta Claude API feature that handles an app's connection to an MCP server, currently supports tools only. For an app that reaches its server solely through the connector, any data Claude needs must be offered as a tool. Suppose a company's server provides event agendas as resources, which are data a person attaches to a message. A booking app the company builds on the connector can't use those resources, so the developers add a tool that returns an agenda.